A pipeline moving from an API key to a Workload Identity Federation profile has one cleanup step that is easy to miss. Setting `ANTHROPIC_PROFILE` is not enough if the old secret is still exported, because the Anthropic Terraform provider will pick the exported variable over the profile and say nothing about it. This holds unless `profile` is set in the provider block. Delete `ANTHROPIC_API_KEY`, and `ANTHROPIC_AUTH_TOKEN` if it is present, from the job or shell that talks to the Claude API.